No separation between one tool run and another is supplied by Anthropic when you host the sandbox yourself for Claude Managed Agents, which is in beta. If an agent executes several tools in that sandbox and you want them kept from affecting each other, the design and the enforcement are both yours. This follows from where Anthropic's security boundary lies: it ends at the sandbox and does not extend to the individual tool executions within it.